**Our finance team works in euros. Can I cap each scheduled agent run at €20?**

Not in euros: `USD` is the only currency. A Claude Managed Agents scheduled deployment (beta, `managed-agents-2026-04-01`) accepts the same `budget` object as a session, `{type: "limit", max_list_cost: {amount, currency}}`, and it caps each run. `amount` is a string in cents, so `"500"` is $5 and a $20 cap is `"2000"`. In the Python SDK:

```python
deployment = client.beta.deployments.create(
    name="Nightly triage",
    agent=agent.id,
    environment_id=environment.id,
    async_tools={"type": "enabled"},
    initial_events=[
        {
            "type": "user.message",
            "content": [{"type": "text", "text": "Escalate or close today's open tickets."}],
        },
    ],
    schedule={"type": "cron", "expression": "0 22 * * *", "timezone": "Europe/Berlin"},
    budget={"type": "limit", "max_list_cost": {"amount": "2000", "currency": "USD"}},
)
```

Each fired session receives a copy of that cap.